**Getting an evidence-linked review draft for each report**

An engineering manager who has quarterly reviews to write needs a document for every direct report, with claims that trace back to real work and wording that fits the team's career framework. Claude Cowork handles this drafting. Given the framework and a team roster, it prepares a separate grounded draft for each engineer, links the supporting evidence, and measures the work against that framework rather than a generic ladder.